Up to 2.5x was the output speed gain announced on November 9, 2026 for Messages API requests to two newly launched models. The figure was an upper limit, and the gain came at premium pricing. Developers could get it on the Claude API, on both Claude Models on Google Cloud offerings (Anthropic managed and Google managed), and through a separate deployment on Microsoft Foundry. The feature was fast mode, and the models were Claude Mythos 5.2 (`claude-mythos-5-2`) and Claude Fable 5.2 (`claude-fable-5-2`).